# Troubleshooting: Claude Code doesn't use the gateway settings you pushed

These entries apply when an administrator has deployed a Claude Code managed settings file that points developers at an LLM gateway with `ANTHROPIC_BASE_URL` and a gateway credential.

**Symptom: startup stops at `This machine's managed settings require a first-party login`.**
Cause: the managed settings contain a forced-login key next to the gateway credential. `forceLoginMethod` and `forceLoginOrgUUID` block `ANTHROPIC_API_KEY`, `ANTHROPIC_AUTH_TOKEN`, and `apiKeyHelper` at startup no matter what value they hold, so the developer can't go further.
Fix: remove the forced-login key from the managed settings.

**Symptom: startup stops at `Administrator policy requires a Cloud gateway sign-in`.**
Cause: this wording appears when the file sets `forceLoginMethod` to `"gateway"` or sets `forceLoginGatewayUrl`.
Fix: take the key out. None of `forceLoginMethod`, `forceLoginOrgUUID`, or `forceLoginGatewayUrl` should be in managed settings alongside a gateway credential.

**Symptom: the file is on the machine, but its gateway address and key helper have no effect.**
Possible cause: the organization also uses server-managed settings. They can take precedence over the managed settings file, and when they do, the file's `ANTHROPIC_BASE_URL` and its `apiKeyHelper` (the command that fetches the gateway key) can stop applying.
Next step: check whether your organization has server-managed settings in place before editing the file again.

**Symptom: the settings work on Windows but not inside WSL on the same managed machine.**
Cause: WSL picks up the Windows managed settings only if `wslInheritsWindowsSettings` is `true`.
Fix: set it to `true`.